**`agent.custom_tool_use` in Claude Managed Agents**

`agent.custom_tool_use` is the event a Claude Managed Agents session emits when the agent invokes a custom tool, a tool whose call the client runs. The event has an `evaluated_permission` field, and the client reads it to see whether to run the call and send back a `user.custom_tool_result` event. Like other client-sent events, that result goes to the session through `POST /v1/sessions/{id}/events`.